**Scheduled tasks, advanced file analysis and the Manual mode review**

Scheduled task runs and chats with advanced file analysis turned on both count among the Claude tab sessions that request a provider review in **Manual** mode. This holds for Claude Desktop 19.28495.1 or later on an LLM gateway deployment, where the model provider behind the gateway performs the safety review and returns a verdict, its decision on an action. Code sessions in **Manual** mode differ, since they don't ask for a review of shell commands.